The internal tool that Mei builds in TypeScript lets colleagues watch an agent edit their code. They have asked for an "undo now" button that works mid-run.

File checkpointing in the TypeScript Claude Agent SDK supports this. The object returned by `query()` is both the message stream and the holder of `rewindFiles()`. Mei turns on `enableFileCheckpointing`, uses `acceptEdits` to approve edits without prompting, and passes `replay-user-messages`, which is required to receive checkpoint UUIDs (the IDs of prompts that start a turn).

```typescript
const response = query({
  prompt: "Refactor the authentication module",
  options: {
    enableFileCheckpointing: true,
    permissionMode: "acceptEdits" as const,
    extraArgs: { "replay-user-messages": null }
  }
});

let safeCheckpoint: string | undefined;

for await (const message of response) {
  if (message.type === "user" && "isReplay" in message && message.isReplay && message.uuid) {
    safeCheckpoint = message.uuid;
  }
  if (yourRevertCondition && safeCheckpoint) {
    await response.rewindFiles(safeCheckpoint);
    break;
  }
}
```

She must replace the undefined `yourRevertCondition` with her own check, in this case the user's button press.